claude.ai/move-claude-science is the address where saved work from the Claude Science desktop app is added to Claude. The step is needed because the standalone app has closed, Claude Science is now in Claude, and saved work doesn't move over automatically, although it won't be deleted. Access to the app ended on December 16, 2026, and on January 8, 2027 for Enterprise plans.